Several different failures of the Claude Tag Create Bundle request, a beta call in the Claude API, share an HTTP status. For example, `bundle_limit_exceeded` and `cmek_not_ruled_out` both use 400, while `remote_sessions_not_enabled` and `api_key_scope_missing` both use 403. General HTTP errors are possible too. To tell the endpoint's specific codes apart, a client reads the response body at `error.details.error_code`.